Yusuf's automation uses an SDK to update the network addresses his Claude Enterprise organization accepts. One run ends in an error, and his wrapper is written to fire the same call again immediately. Looking at the list afterward, he finds that the "failed" change had gone through.

This can happen with the Replace IP Allowlist endpoint of the Claude API, `POST /v1/organizations/ip_allowlist`. An SDK can retry a request by itself, so the error Yusuf sees can follow an earlier attempt that applied. His wrapper should wait a few seconds and read the list before it retries. The read shows whether the change is already there and supplies the current `ip_ranges_version`, the version string a replace must send.

The IP Allowlist API is in beta, and requests need the header `anthropic-beta: admin-ip-allowlist-2026-10-22`.